"Instead of getting mad, get involved," said Evan Dreyer, and Anthropic's case study builds on that advice to argue that grassroots groups able to match corporate expertise can come to companies with workable solutions as informed stakeholders and leave the role of adversary behind. The framework it calls replicable for other communities is using Claude to bring together historical documents, regulatory requirements and technical specifications, the approach Dreyer's Tahoe Lead Removal Project took with Lake Tahoe's lead cables.